Async tools arrived in Anthropic's `ant` CLI with version 2.18.0, released on 2026-12-09. The addition had three parts: a `status` field on tool results, the `wait_20261101` tool, and `capabilities.async_tools`. Managed Agents changed in the same release, gaining `async_tools` on both sessions and deployments, and gaining `permission_policy` on custom tools.